To hand the output of a Model Context Protocol (MCP) tool back to Claude, a Python client built on the Messages API records the turn in a fixed order. In the 2026-07-28 MCP client tutorial, nothing is appended to the history until all of the turn's calls are finished. The assistant's `response.content` then goes in, followed by one user message whose content is the `tool_results` list. Each call that went through contributes a dictionary with the request's ID, the output converted to Messages API blocks by the `tool_result_content` helper, and an error flag. That dictionary's type is `tool_result`.

```python
# one entry per call that went through
{"type": "tool_result", "tool_use_id": tool_use.id,
 "content": tool_result_content(result), "is_error": bool(result.is_error)}

# after all calls of the turn
self.messages.append({"role": "assistant", "content": response.content})
self.messages.append({"role": "user", "content": tool_results})
```